An amateur-astronomy app answers questions like "when does Jupiter rise here?" and wants Claude to run the arithmetic as real code. Its setup screen filters models on a Models API flag whose name looked right, `capabilities.code_execution`, and the developer now doubts that it means what she assumed.

That flag covers a different question. As of October 6, 2026, the top-level `capabilities.code_execution` reported whether code can call the other tools in the request. Whether a model accepts the code execution tool itself was reported one level deeper, in `capabilities.server_tools.code_execution`, part of the `capabilities.server_tools` field added that day.

The filter should fetch `GET /v1/models` (all models) or `GET /v1/models/{model_id}` (one model) and read `capabilities.server_tools.code_execution`. The top-level field matters to this app only if the code is meant to call tools that the app supplies, such as its star-catalog lookup.